For searching the web with Exa AI, fetching and extracting content, or running research that takes several steps, the Claude marketplace lists a plugin that covers all three jobs. These functions are exposed through MCP (Model Context Protocol) tools and through skills. The plugin is named Exa Deep Research, and its listing is found at claude.com/marketplace/plugins/exa.